# Decision guide: which documents to give the integration-management skill

Before running `--init` on integration-management, the post-closing M&A tracker in the corporate-legal plugin of Anthropic's claude-for-legal repository, decide what to hand over. The result depends on it.

**If you hold the full purchase agreement (PA), share it.** The skill calls it the ideal input, since the PA's Required Consents schedule and its post-closing covenants section are the authoritative source for hard deadlines and legal obligations. Claude is instructed to read five parts: the post-closing covenants, the Required Consents schedule, the survival periods, the escrow terms and the earn-out provisions.

**If you lack the PA, share any combination of these:**
- a deal summary or term sheet
- outside counsel's integration to-do list or post-close checklist
- an existing workplan or tracker, which is imported and continued
- a closing checklist
- the Required Consents list alone, for when outside counsel holds the PA

**If the deal folder already has `closing-checklist.yaml`,** it is read automatically. Its post-closing items enter the workplan under Day 1 or Day 30 with their checklist status intact.

**If nothing is written down,** describe the deal in plain terms: who was acquired, when it closed and what remains open.

| You provide | The tracker contains |
|---|---|
| Full PA | A complete workplan, Required Consents with deadlines, and PA dates |
| PA and a contract list | The full tracker plus the contract assignment tier list |
| Deal summary or to-do list | A standard workplan skeleton, with placeholders for Required Consents |
| Nothing | A standard scaffold; the attorney adds the consents and contract lists |

Partial inputs yield a starter tracker for the attorney to fill in, because the tracker is meant to be built out as information arrives.